**`user.define_outcome` or `user.message`: when to send it (Claude Managed Agents)**

`user.define_outcome` and `user.message` are the two kickoff events that set a Claude Managed Agents session to work, and a client picks one, never both. The first, paired with a rubric, is the default for a job with one deliverable, while the second suits conversational sessions. Whichever is chosen, it goes out only after the session's event stream has been opened. Sending the kickoff and then opening the stream is the wrong order.